Sending the identity provider's JWT alone is not enough to authenticate an app to `auth.claude.com` in the Claude Platform OAuth beta. Each `POST` to the pushed authorization request (PAR), token or revocation endpoint that relies on such a JWT needs three values in its body. The JWT goes in `client_assertion`, the string `urn:ietf:params:oauth:client-assertion-type:jwt-bearer` goes in `client_assertion_type`, and the app's client ID goes in `client_id`, which the assertion does not replace.